The agent that Yasmin Das built during the breakout of Anthropic's Agent SDK workshop behaves well, but every answer comes from made-up records. She works in sales operations and assumes that connecting it to her company's live systems means rewriting it from scratch.

No rewrite is needed: a breakout agent becomes a real agent once its mock tools are swapped for real integrations. The workshop uses mock data on purpose, to keep attention on Claude Agent SDK patterns and avoid depending on third-party uptime.

In the SDK's Python API, a tool is a capability that the model chooses to call, defined with the `@tool` decorator. The `@tool` contract is the same whether the implementation returns mock data or calls a real API. Yasmin replaces each mock implementation with a real API call to her own system, and the agent code does not change.